**How does my MCP App tell Claude whether it can run inline or full screen?**

*I'm building my first MCP App. Somewhere I need to say which layouts it handles, but I can't find where that goes. Can it also switch layouts later?*

An MCP App, an interactive interface shown within a Claude conversation, declares its display modes during initialization. List the modes you support in `appCapabilities.availableDisplayModes` in the `ui/initialize` message. The host replies with the modes that it supports, so your app learns what is available in that environment.

Claude offers two modes, `inline` and `fullscreen`. To move from one to the other while the app is running, send a `ui/request-display-mode` request. On web and desktop, an app shown in the side panel beside the conversation also reads the `fullscreen` mode.